**Q: Once Claude Code's built-in safety check ends, who reviews what Claude does on websites in the built-in browser of Claude Desktop on third-party (3P)? We run Manual, Accept edits, and Auto mode.**

In those three permission modes, your model provider does the review after the built-in safety check ends, where Auto mode is available. An action that doesn't get a review either waits for the user's approval or doesn't run.

Check your site policy for one exception. If `builtinBrowserDefaultDomainPolicy` is `block`, some actions in **Manual** and **Accept edits** mode can run without a review on the sites listed in `builtinBrowserAllowedDomains`. Bypass permissions mode works differently: in Claude Desktop 20.24353.0 or later, Claude's actions on a site run there without a review.